**Folder restrictions for Code sessions on remote machines**

When a Code session in Claude Desktop ran on an SSH host, the folders checked were the ones on that remote machine, beginning with the release of 2026-07-16. This held for third-party (3P) deployments and came with v1.22209.0, which brought SSH sessions under an existing rule. The rule that was extended in this way was the allowed workspace folders policy.